Priya runs a lab's data pipeline, and one step calls `claude -p` to summarize instrument logs. It has begun failing with `Failed to authenticate: OAuth session expired and could not be refreshed`, and the script gives her no prompt where she could sign in.

The `-p` flag puts Claude Code in non-interactive mode. To repair an expired claude.ai login there, she starts an interactive session in the same environment as the script:

```bash
claude
```

She completes `/login` in that session and then reruns her `claude -p` command.

If the pipeline runs where nobody can sign in interactively, Claude Code offers two other ways to authenticate. Priya can use `ANTHROPIC_API_KEY`, or she can generate a long-lived token with this command:

```bash
claude setup-token
```